**Our memory store has sprawled way past what it was meant for, but the agent still needs what's in there. How do we stop adding to it without cutting the agent off?**

Attach two stores to the session. Claude Managed Agents memory stores (beta) can be attached with `read_only` or `read_write` access. Add a fresh store to receive new content, and attach the overgrown original with `read_only` access. The agent can then read from both while its writes go only to the new one.

The fresh store also comes with its own 10,000-memory limit. Don't archive the original for this purpose: archiving does make a store read-only, but it also prevents attachment to new sessions and can't be reversed.